A consultant is tidying up a client's Anthropic organization. For his inventory he wants retired Workspaces and the organization's default one on the list too, and while testing he wants only a handful of results.

Three optional arguments of the `anthropic_beta_workspaces` data source, part of the public beta Anthropic Terraform provider, cover these wishes. The Boolean `include_archived` sets whether Workspaces that have been archived are in the response. The Boolean `include_default` sets whether the organization's default Workspace is in it. The number `max_items` is the maximum number of items to fetch.

```hcl
data "anthropic_beta_workspaces" "inventory" {
  include_archived = true
  include_default  = true
  max_items        = 5
}
```

For the full inventory, he removes `max_items` or sets it to 0. In both cases, unset or 0, the data source fetches all items.